**Q: Plugin's installed, nothing's built. Will the Claude for commerce generator just dump code on me without knowing my stack?**

It asks first. With the Claude for commerce plugin in Claude Code, the starting command for a new agent is:

```
/scaffold-commerce-agent
```

The command interviews you about your stack and then plays the plan back, so you see what it intends to build. After that it scaffolds the agent on the blueprint's reference packages. You can get a shopping agent, which customers use inside your app, a merchant agent, which supports the people running the store, or both of them.